**How to update streaming tests and type checks for the `anthropic` Python SDK 1.x**

A test suite written against 0.x may assert on stream types or call `parse()` with a `stream` flag. Both patterns need edits on 1.x.

**1. Find every `isinstance` check on `anthropic.Stream` or `anthropic.AsyncStream`.** In 0.x, a compatibility shim let those checks match objects from the `client.messages.stream()` helper, with a `DeprecationWarning`. Version 1.x dropped both the shim and the warning, so the same check on a helper object returns `False`.

**2. Pick the class by where the value came from.** An object from `client.messages.stream()` is an `anthropic.lib.streaming.MessageStream`, or an `AsyncMessageStream` in async code. Leave `anthropic.Stream` in place only when the value is a raw stream returned by `create(stream=True)`.

**3. Remove `stream` from `parse()` calls.** Neither `messages.parse()` nor `beta.messages.parse()` takes that argument in 1.x, and `stream=True` never made them stream in 0.x either. Where a test passes `stream=False`, delete the argument and change nothing else.

**4. Move `stream=True` cases to the streaming helper.** It supports the same structured-output types, so a class such as `Order` is passed unchanged:

```python
from anthropic.lib.streaming import MessageStream

with client.messages.stream(..., output_format=Order) as stream:
    assert isinstance(stream, MessageStream)
    message = stream.get_final_message()
if message.stop_reason != "end_turn":
    raise RuntimeError(f"No structured output: {message.stop_reason}")
order = message.parsed_output
```

The `stop_reason` test comes before the read of `message.parsed_output`. Any value other than `"end_turn"` should raise.